**How to audit inventory and key access in the EFS CloudFormation template**

Anthropic publishes a review-only copy of the CloudFormation template for a customer-held Amazon S3 bucket used with Enterprise Frontier Safeguards (EFS) on Claude Platform. The bucket produces daily inventory reports, stored in the same bucket. These steps show who writes and reads them.

1. **Find the writer.** In the bucket policy, `S3DeliversInventoryReports` allows `s3.amazonaws.com` to `s3:PutObject` into `inventory/` and `safeguards-data/inventory/`. Confirm its three conditions:

```yaml
Condition:
  StringEquals:
    aws:SourceAccount:
      Ref: AWS::AccountId
    s3:x-amz-acl: bucket-owner-full-control
  ArnLike:
    aws:SourceArn: {"Fn::Sub": "${RetentionBucket.Arn}"}
```

`RetentionBucket` is the template's bucket resource, so delivery must originate from this bucket, in this account, with that ACL value.

2. **Find the full reader.** The maintenance role's `ReadInventoryReports` statement grants `s3:GetObject` on both inventory folders. The same role reads the bucket configuration.

3. **Find the narrower reader.** The verify role, used for "Test setup" and later checks, may read `manifest.json` and `manifest.checksum` in those two folders through `ReadInventoryManifests`, a statement that Anthropic did not use when the template was written. Its regular work is handling test objects under `verify/` and `safeguards-data/verify/` and reading the bucket configuration.

4. **Check how the key is reached.** For the ingest, read and maintenance roles, every KMS grant on the bucket's key includes this condition, which confines use of the key to S3:

```yaml
Condition:
  StringEquals:
    kms:ViaService: {"Fn::Sub": "s3.${AWS::Region}.${AWS::URLSuffix}"}
```